**Q: Does the half-price deal on Claude batches cover only input tokens? My outputs are long, so that's where the money goes.**

It covers both. The Message Batches API, at `POST /v1/messages/batches`, charges 50% of standard prices, and that 50% reduction applies to all token usage. Long outputs are discounted the same way the prompts are.

The difference from a regular Messages API call is timing. A batch is a group of Messages API requests that gets processed asynchronously: you submit the requests together, the work happens in the background, and you collect the results afterward. For a workload such as generating long reports that can be picked up later, the Message Batches API halves the token cost.